**Inline, panel or modal: placing components in the email agent demo**

Inline, panel and modal are the three ways a custom component can appear in the design proposed for the email agent demo, part of the `anthropics/claude-agent-sdk-demos` repository. These components are written in React and visualize UI state, which is stored application data such as tasks or meetings. A developer is therefore not limited to one form of display. Among the benefits in the demo's UI State and Components Specification, this choice of three is called flexibility.